# Glossary: five terms for building agents with Anthropic-provided tools

These entries cover vocabulary that comes up when assembling the `tools` array of a Claude API request.

**Cite-then-fetch.** A pattern that joins web search with web fetch. The search yields candidate URLs along with short snippets. Claude looks over the snippets and retrieves only the two or three pages that appear relevant, which avoids pulling down every result in advance.

**Client-executed.** Said of a tool that your own application runs on Claude's behalf. The text editor and bash tools, which together form the usual coding agent, are both of this kind, so your application decides what files and commands can be reached. If the agent works on untrusted code, give it a constrained working directory and a command allowlist.

**Computer use tool.** The all-in-one choice, which operates an entire desktop and thereby subsumes most other tools. Screenshots go to Claude, and mouse and keyboard actions come back, so Claude can drive any application that a person can.

**Browser use tool.** A tool for work that happens wholly inside webpages, such as completing forms, reading content, or moving between tabs. Your application operates a browser under its control and returns screenshots or page state. Besides clicking and typing, Claude calls page-aware member tools, which lets it target element references as well as pixel coordinates.

**Orthogonal.** The relationship between the memory tool and everything else in the array. Adding memory alters nothing about how the other tools behave, so it can accompany any of them. It supplies a place where Claude records facts and later retrieves them, preserving information that would vanish when the context window resets.